**Two engineers plan a full tagging sweep of claude.ai projects**

Priya and Tomas need every claude.ai project in their company labeled through the project tag endpoints, a beta feature of Claude Platform. They start with the list of IDs.

**Tomas:** I have the spend export from Organization settings. Can we loop over that?

**Priya:** It lists only projects that had spend in the period you picked, and that period reaches back 30 days at most. A project that was quiet all month is missing.

**Tomas:** Then the Claude Enterprise Analytics API?

**Priya:** That filters on activity in the period we request, and for classic projects, the kind that exists alongside the new projects experience, it means chat activity. An unused project still won't appear. List projects in the Compliance API is the one that returns every project, including those nobody has used and classic projects that were deleted. The ID comes back in `id`.

**Tomas:** What does it require?

**Priya:** The Compliance API has to be turned on, and the key needs the `read:compliance_user_data` scope.

**Tomas:** I'll add that scope to the key that writes the tags.

**Priya:** Keep them apart. Whoever holds a key with that scope can read every chat, file, and project in the organization. One key lists projects, and a different key sets tags.

**Tomas:** So one Admin API key tags everything, across our three linked organizations?

**Priya:** No. Each Claude organization linked under the parent organization needs its own Admin API key, so the tagging step uses three and picks the one that matches the project's organization.